No second application is needed when a company already holds Anthropic's approval and a software vendor then asks it to apply for zero data retention or the beta Enterprise Frontier Safeguards program on its Claude requests. Two actions remain for that company: first it links its organization, and afterward it finishes setup. The linking starts from the link that the vendor sent, which leads to the Verification Portal, the site that Anthropic uses for program applications.